A research scientist asked Claude Code, in a cloud session, to clean up a plotting notebook. Claude reported the edits, but the diff view showed nothing for the notebook. She suspected that the change had been lost.

Her repository uses `nbstripout`, a git filter that alters notebooks, and that explains the blank view. Claude Code 2.1.348 (December 15, 2026) changed diff views in sandboxed, cloud and Remote Control sessions to show no content for files that the repository's own git filters change. Notebooks under `nbstripout` are one example.

An empty diff for such a file therefore says nothing about whether it was edited. In those three kinds of session she should check the notebook another way, such as opening the file itself, before she accepts or discards the work.